# What a central team configures for Claude Code

In a large Claude Code deployment, some configuration is best done once for everyone. It falls into two groups: context, which tells Claude Code more, and controls, which limit what it does.

## Context

The first source of context is written documentation. A CLAUDE.md file helps Claude Code understand a codebase and its coding standards. Such files can live at multiple levels: a repository can carry its own, and an organization can deploy one that applies company-wide.

The second source is MCP, which connects Claude Code to further information such as ticket management systems or error logs. The recommended arrangement is for one central team to configure the MCP servers and check a `.mcp.json` configuration into the codebase, so that all users benefit from the work.

## Controls

Permission rules, set in managed settings, determine what Claude Code is allowed to do.

The `allowedProviders` key, set in endpoint-managed settings, determines which API providers a managed machine may use. It is available from Claude Code v2.1.285 onward.

Model pins determine when users move to a new model. They matter for deployments through Amazon Bedrock, Google Cloud's Agent Platform, Microsoft Foundry, or Claude Platform on AWS, and they are set with `ANTHROPIC_DEFAULT_FABLE_MODEL`, `ANTHROPIC_DEFAULT_OPUS_MODEL`, `ANTHROPIC_DEFAULT_SONNET_MODEL`, and `ANTHROPIC_DEFAULT_HAIKU_MODEL`.

| Question | Mechanism |
|---|---|
| How does Claude Code learn our coding standards? | CLAUDE.md files |
| How does it see tickets or error logs? | MCP servers in a checked-in `.mcp.json` |
| What actions may it take? | Permission rules in managed settings |
| Which providers may a machine call? | `allowedProviders` |
| When do users get a new model on a cloud provider? | Pinned model versions |